**The Ultralytics YOLO plugin for Claude**

Ultralytics YOLO is a plugin listed in the Claude marketplace at claude.com/marketplace/plugins/ultralytics-yolo. It supplies agent skills for Ultralytics YOLO and Ultralytics Platform, and the description of each skill states when that skill should be used. According to the listing, the skills together span model selection, dataset annotation, training, tuning, inference, export and deployment. That work can run through the Platform web UI, the Python package, and two command-line interfaces (CLIs) named `yolo` and `ul`.

Eight skills make up the plugin: platform-cli, yolo, yolo-datasets, yolo-export, yolo-inference, yolo-models, yolo-training and yolo-tuning. Six of the names join the prefix `yolo-` to an area of work. The remaining two are scoped differently.

The skill called simply yolo is the broadest. Its description says to use it for "ANY task" involving Ultralytics Platform, the `ultralytics` Python package, the `yolo` CLI or YOLO model weights, which are `.pt` files. The activities it names include dataset annotation, training, validation, prediction, tracking, export and deployment.

The platform-cli skill is defined by how Ultralytics Platform is reached. It applies when someone operates the Platform from a terminal, a script or app code. One route is the ul cloud CLI, whose commands follow this pattern:

```
ul cloud RESOURCE OPERATION key=value
```

Another route is the Python SDK (software development kit), distributed as the PyPI package `ultralytics-platform`. The two Python names belong to different descriptions: `ultralytics` is the Python package named under the yolo skill, while `ultralytics-platform` is the SDK package named under platform-cli.